After a conveyor bearing failure, a maintenance scheduler hopes for advice on whether the service routine should change, but the current schedule is not in anything the plant has exported or connected. The `breakdown-to-next-report` skill in Anthropic's Claude for Manufacturing plugin normally drafts a PM plan adjustment for the planner, where PM means preventive maintenance. When the current PM plan is not available, the step is not dropped. It degrades to a recommendation that first asks what today's interval is. The skill states the rule in bold: "The step stays either way." For the scheduler, this means Claude begins by asking how often the maintenance is currently done, and the output still includes a recommendation about the plan even though the existing plan could not be read.